**Question: Quick, Standard, Deep. What's the difference?**

These are the three review levels in Claude Code Review, and each one trades thoroughness against time and money.

Quick makes a lighter pass over the pull request. It is the fastest level and has the lowest cost.

Standard balances depth, speed, and cost. It is the default level.

Deep is the most thorough pass. It takes the longest and costs the most.

Pick Quick when speed and low spend matter most, and Deep when thoroughness is worth the wait and the price. An Owner or Claude Ship admin selects the level in **Organization settings > Claude Ship** on claude.ai.